**How to turn on token-efficient tool use and the text_editor tool (as announced March 13, 2025)**

Tool use is the capability that lets a developer equip Claude with custom client-side tools and functions. Typical tasks include extracting structured data from unstructured text and automating simple tasks via APIs. On March 13, 2025, Anthropic announced two additions in this area alongside other updates for Claude 3.7 Sonnet. The steps below describe the setup as it stood at that announcement.

**Token-efficient tool use**

1. Prepare a tool use request that is addressed to Claude 3.7 Sonnet.
2. Add this beta header to the request:

```
token-efficient-tools-2025-02-19
```

3. When working through the SDK, use the beta SDK with:

```
anthropic.beta.messages
```

The feature was in beta on the Anthropic API, Amazon Bedrock and Google Cloud's Vertex AI. Anthropic put the saving in output tokens at up to 70% for Claude 3.7 Sonnet, and it reported that early users saw a 14% reduction on average. The first figure is a maximum and the second is an observed average.

**The text_editor tool**

This tool lets Claude edit specific portions of text. Implementation has two parts:

1. Provide the `text_editor` tool in the API request.
2. Handle the tool use responses that come back.

At announcement, `text_editor` was offered on the same three platforms: the Anthropic API, Amazon Bedrock and Google Cloud's Vertex AI.